The `clear-addin-cache` scripts of Anthropic's claude-for-msft-365-install plugin cannot touch a Claude for Office user's data. Chat history, skills, MCP registrations and memory are stored by the WebView and keyed by the origin the add-in is served from, not by add-in ID. On macOS that data lives in `Data/Library/WebKit/WebsiteData`, a different subtree from the manifests in `Data/Documents/wef`. On Windows the script only ever writes to the `HKCU` registry hive and never to disk.